"Conflict" keeps showing up in the logs of a real-estate brokerage's migration tool. It copies a spreadsheet of domains and credentials into a Claude Tag Bundle, and after a crash it restarted from row one. The developer fears that the Bundle now holds doubles.

It doesn't. The Claude Tag API (beta, Claude Enterprise organizations only) creates no duplicate when the same credential or the same domain entry is added to a Bundle a second time. It answers `409` and names the reason:

- `credential_already_exists` for a repeated credential
- `domain_already_exists` for a repeated domain entry

The tool can read `error.details.error_code`, mark the row as already present when it sees either code, and move on. It should check the code and not just the status, because a `409` conflict error can also come from another caller changing the same setting or instructions mid-request.